The break-trace skill in Anthropic's GL Reconciler plugin (`anthropics/financial-services`) gives example root-cause statements for four kinds of general ledger (GL) versus subledger break. In the timing break, the GL posted on settle date (T+2) while the subledger posted on trade date, so it will clear later. In the FX break, the subledger used the WM/R 4pm rate and the GL used Bloomberg close. In the mapping break, the subledger fed a different GL account than the mapping table lists, and it is raised to reference-data. In the duplicate post, the subledger posted a trade twice and one is suppressed.